**Q: For latency planning, how many extra model round trips should I pencil in per task when my agent uses an advisor?**

Plan on about one or two. In an executor-advisor pairing, the executor model does the task and consults a second model, the advisor, for guidance. Each consultation is an extra frontier-model call, and it sits on the task's critical path, so it adds to the time the task takes.

Two measurements from Anthropic's internal agentic-coding benchmark support that range. The August 2026 pairing, a Claude Opus 5 executor with a pre-release Claude Fable 5.1 advisor, averaged about two consultations per attempt. The September 2026 pairing, Claude Opus 5.5 with the released Claude Fable 5.1, requested 1.39 consultations per attempt and received 1.35.